**Expiry of the `next_page` cursor in Get Cost By Dimension**

A `next_page` cursor from Get Cost By Dimension (`GET /v1/organizations/analytics/cost`, a beta endpoint of the Claude API) does not stay valid indefinitely. The cursor is the opaque value that a client passes as the `page` parameter to get more rows, and it can expire once the underlying cost data refreshes. A request that carries an expired cursor returns HTTP 410. Pagination must then start over at the first page. The data behind this endpoint is typically refreshed every 4 hours.